The TouchDesigner plugin is an entry in the Claude plugin marketplace, at claude.com/marketplace/plugins/touchdesigner. It lets a user build and refine TouchDesigner projects with Claude. The listing sets two prerequisites. TouchDesigner itself must be installed, and a component named `tdmcp.tox` must be running in it. An installed copy of TouchDesigner without that component running does not meet the stated requirement.